"Follow your plant's lockout procedure before anyone works on a machine. This is not a safety assessment, and a machine this report does not name is not cleared." Claude is told to write that warning in a Claude for Manufacturing morning report when the `pulse_compute.py` lockout script fails or cannot be run. Before writing it, Claude assembles the lockout list and the list of machines down or under repair from all the records. The instruction is the fallback in the lockout check of the `daily-production-report` skill.